**Experienced Bedrock admin here. After updating, does the Claude apps gateway need any extra AWS permission for token counting?**

Grant `bedrock:CountTokens`. Claude Code 2.1.295 (October 8, 2026) improved token counts behind a Claude apps gateway on Amazon Bedrock by having the gateway fetch them from AWS's CountTokens API. Before that release, it got the counts by sending a one-token model request. These counts are the ones that `/context` and large file reads depend on in Claude Code. Using the CountTokens route requires the `bedrock:CountTokens` permission, so add it to what the gateway is allowed to do in AWS.